Halfway through reorganizing workspaces for a language-learning app, a developer sees every request start to return 401. Nothing in her script changed, and the same terminal worked earlier after she signed in as an admin with the `ant` CLI.

The likely cause is expiry. The `org:admin` access token that she exported to `ANTHROPIC_AUTH_TOKEN` for the Admin API is short-lived, and nothing renews it in that variable. Recovery has two steps.

First, she reruns the export, which gets a new token if the old one has expired:

```bash
export ANTHROPIC_AUTH_TOKEN=$(ant auth print-credentials \
  --profile admin --access-token)
```

If requests still return 401, she signs in again with the same `ant auth login` command she used originally and then reruns the export. In her case that command was:

```bash
ant auth login --profile admin --admin
```

Had she signed in with `--scope "org:admin"`, she would repeat that form.